**"Add the connector for your organization" and "set it up as a managed connector"**

The phrases "add the connector for your organization" and "set it up as a managed connector" can appear in Claude Desktop on 3P (third-party) messages about a plugin's remote MCP server. When a message asks for either, the administrator can replace the plugin server with a `managedMcpServers` entry. The app uses that entry in place of the plugin server when the `url` or the name is the same.